Gareth, an IT administrator at a furniture retailer, wrote a tool that prints "check your API key" whenever a request comes back with status 403. He is extending it to close out workspaces in the company's Claude organization and wonders whether one blanket message is enough.

Archive Workspace, the Claude API's beta organization endpoint at `POST /v1/organizations/workspaces/{workspace_id}/archive`, has a named error code that arrives with HTTP status 403: `sandbox_egress_restricted`. To see it, Gareth reads `error.details.error_code` in the response body. Like any method, this endpoint can also return the Claude API's general HTTP errors, so the status number alone does not tell him whether he received this particular code.

He changes the tool to inspect `error.details.error_code` on failures, print `sandbox_egress_restricted` when that value appears, and fall back to general error handling otherwise.